Starting a chat on Claude Sonnet 5.5 and handing turn 12 to Claude Opus 5.5 means that turn 12 reads nothing cached during the first eleven turns, even when the tools, system prompt and messages are byte-identical. No `cache_control` breakpoint rescues it. The Claude API keeps prompt cache entries separate for each model, a property described as model-scoped caching, and any mid-conversation swap between models throws away the whole cache.